Safe iteration is one of the reasons Claude Managed Agents versions its agents. An agent is the persisted configuration (model, system prompt, tools, MCP servers, skills), and a session is a stateful interaction that references it. When `POST /v1/agents/{id}` changes the agent, the change lands in a new immutable version rather than editing the old one. Sessions already running on the old version are not broken by the update, so a developer can keep refining the agent while earlier work continues.